**Keeping users from overriding a single Auto mode block**

Starting with Claude Desktop 19.39161.1 on 3P, a block from the Auto mode safety classifier in a Code session is usually followed by a question from Claude Code, and the user can let the command through. A `soft_deny` rule doesn't prevent that prompt. To keep a command such as publishing a package from being approved after its first block, place the rule in the `hard_deny` list of `autoModeRules`. Even then, repeated blocks lead Claude Code to ask about any blocked call.